**Does the Claude API version go in the JSON body?** I'm poking at the Messages API from a terminal, no SDK installed, and want version `2026-10-21`.

**Answer:** It goes in a request header named `anthropic-version`. That header sits beside the ones for your API key and content type:

```bash
curl https://api.anthropic.com/v1/messages \
  -H "x-api-key: $ANTHROPIC_API_KEY" \
  -H "anthropic-version: 2026-10-21" \
  -H "content-type: application/json" \
  -d '{
    "model": "claude-opus-5-6",
    "max_tokens": 1024,
    "messages": [{"role": "user", "content": "Hello, Claude"}]
  }'
```

The body here carries only the model, the token limit and the messages. If you're converting existing `2023-06-01` requests, change the header in the same release as your fixes for the breaking changes, and test against `2026-10-21` first.